# Code review: a project settings file for Claude Code

A teammate proposes committing this as `.claude/settings.json`, the project-level Claude Code settings file:

```json
{
  "vimInsertModeRemaps": {
    "jj": "<Esc>",
    "jkj": "<Esc>"
  },
  "voiceEnabled": true,
  "includeCoAuthoredBy": false
}
```

**`vimInsertModeRemaps`: wrong file.** This key maps two-key INSERT-mode sequences to Escape in vim editor mode. Its scope is user or managed settings only, so a repository can't remap anyone's keystrokes. Move it to your own `~/.claude/settings.json`.

**`"jkj"`: invalid entry.** Each key must be exactly two printable characters typed in sequence, with `"<Esc>"` as the only supported target. Claude Code ignores anything else, so this three-character entry would do nothing even in the right file.

**`voiceEnabled`: deprecated.** The `voice` object replaced it in v2.1.92. Claude Code still reads the old Boolean, and `true` enables dictation for people logged in with a claude.ai account whose organization's policy allows voice. A new file should set `voice.enabled`, which wins when both are present.

**`includeCoAuthoredBy`: deprecated.** `attribution` replaced it in v2.0.62. The key defaults to `true`, and `false` is still honored, omitting the commit trailer and the pull request attribution text unless `attribution` sets `commit` or `pr`. New configurations should use `attribution`. If the goal is no attribution at all and some teammates run versions before v2.1.281, avoid `"attribution": false`, since those versions would skip this whole file. Empty strings plus `sessionUrl: false` are the form to use.

Suggested revision:

```json
{
  "voice": {
    "enabled": true
  },
  "attribution": {
    "commit": "",
    "pr": "",
    "sessionUrl": false
  }
}
```